**Turn-scoped system message: what it may hold**

A turn-scoped system message is a Claude API `role: "system"` message that expires at the next user message, available with beta `mid-conversation-system-clear-at-2026-08-21`. Two restrictions apply to it. Its content is limited to `text`, and it does not take a `cache_control` marker, the field that sets a prompt-cache breakpoint. An application that caches its prompt sets the breakpoint on the preceding user turn.

```json
{"role": "system", "clear_at": "next_user_message", "content": "Reply in one paragraph."}
```